A crop-monitoring startup reaches Claude through Amazon Bedrock, and a developer wants to poke at it from the command line. He has an old install of the Anthropic CLI (`ant`) and a saved login profile, and he isn't sure how to make the tool choose Bedrock.

First comes the version: Amazon Bedrock needs `ant` 2.15.0 or later. Rerunning the install script upgrades the CLI:

```sh
curl -fsSL https://platform.claude.com/install/ant.sh | sh
```

He then sets `ANTHROPIC_BEDROCK_REGION` or passes `--bedrock-region`; either one selects Bedrock. In the first-match-wins credential order, this check comes after the Microsoft Foundry settings and before the active or default profile on disk. His saved profile therefore doesn't get in the way unless he names it explicitly, but an earlier match such as `ANTHROPIC_API_KEY` or a Foundry key would win.